`anthropic.BetaManagedAgentsAgentToolConfigParamsUnion` is the element type of the `Configs` slice in the Go SDK's Claude Managed Agents toolset. The `web_fetch` tool is set through its `OfWebFetch` variant and `web_search` through `OfWebSearch`, each with a struct of its own, so disabling both takes one entry per tool.

```go
Configs: []anthropic.BetaManagedAgentsAgentToolConfigParamsUnion{
    {OfWebFetch: &anthropic.BetaManagedAgentsWebFetchToolConfigParams{Enabled: anthropic.Bool(false)}},
    {OfWebSearch: &anthropic.BetaManagedAgentsWebSearchToolConfigParams{Enabled: anthropic.Bool(false)}},
},
```